A support agent at an online language school is walking a student through enrollment while viewing the student's browser. The student reloads the page in Safari, and the shared view never comes back.

The school's site uses the Zoom Cobrowse SDK, whose reconnection after a page refresh requires third-party cookies. When refresh reconnection doesn't work, the fix given by the `zoom-cobrowse-sdk` skill in the partner-built Zoom plugin (anthropics/knowledge-work-plugins) is to enable third-party cookies in the browser settings.

The skill lists three affected scenarios: browser privacy mode, Safari with "Prevent cross-site tracking" enabled, and Chrome with "Block third-party cookies" enabled. Since this student uses Safari, the agent asks whether "Prevent cross-site tracking" is on and whether the window is in privacy mode. For a Chrome user, the setting to check would be "Block third-party cookies".